"Download a version's files" is the Claude Enterprise Plugins API operation at `GET /v1/organizations/plugins/{plugin_id}/versions/{version}/content`. With the `read:plugins` scope and a version ID in the path, it responds with the stored `.zip` archive under `Content-Type: application/zip`. The version's content-scan result has no bearing on whether the archive is returned, so an admin can inspect a version that is being withheld from members.